**Making a Claude Code plugin's releases resolvable by dependents**

An author whose plugin is used as a dependency has one job at release time: give the dependent plugins something to match their version ranges against. In Claude Code, a marketplace entry can depend on other plugins, and the versions it asks for are looked up through git tags. The author therefore tags each release with the plugin name, then `--v`, then the version. Written as a pattern, the convention is `<plugin>--v<version>`.